No additional purchase is needed for existing Biopharma OS customers who want to use DrugBank's data inside Claude; they can connect directly. The condition is that the Biopharma OS account must be active, since an active account is required. These terms apply to the DrugBank plugin listed in the Claude marketplace, which links Claude to DrugBank's Biopharma OS.